# Code review: updating a credit report script for Claude for Government 2026.12.16.1

**Change under review.** A Python script reads the CSV exports downloaded from an organization's **Analytics** page in Claude for Government. The pull request updates the names that it looks up:

```python
# Credit burndown file
# before: SPEND = "spend_usd"
SPEND = "account_spend_usd"

# export_info.csv
# before: RANGE_START, RANGE_END = "credit_from", "credit_to"
RANGE_START = "credit_burndown_from"
RANGE_END = "credit_burndown_to"
```

**Comment 1: the renames are right.** Release 2026.12.16.1 marked these three name changes as breaking, and the new strings match. One piece is missing. The same release gave the **Credit top-ups** download a single date in its file name where it used to carry a range, so any pattern that expects two dates needs fixing too.

**Comment 2: check what the spend number means.** That release changed the credit burndown and the days-remaining figure to count the spend of every active organization on the billing account. A report that labels the value as one organization's spending is wrong when several active organizations share the account.

**Comment 3: two old assumptions are gone.** The Credit top-ups export no longer stops at the last 30 or 90 days, so the script should filter by date itself if it wants a short window. Empty credit files were also removed from the **Download** menu and from its ZIP archive, so the script should tolerate a credit file that is absent.

**Comment 4: a suggestion.** If the report's readers mainly want to know who or what drove the spending, point them at the **Breakdown** tab that 2026.12.16.1 added, in beta, to the organization's Analytics page. It shows usage and estimated spend by member, product, or model, for up to 31 days at a time.